An IT integrator named Fatima has a retail client with four requests: a chat bot for staff, calling features inside a sales tool, an app for the support center, and an automated agent wrapped for web and mobile.

Each request matches a product-specific build workflow in the Zoom plugin for Claude, from `anthropics/knowledge-work-plugins`. The chat bot goes to `/build-zoom-team-chat-app`, which builds Team Chat user or chatbot integrations. Calling goes to `/build-zoom-phone-integration`, which builds Zoom Phone integrations around Smart Embed, APIs and events. For the support center, `/build-zoom-contact-center-app` builds Contact Center app, web or native integrations. The last request fits `/build-zoom-virtual-agent`, which builds Virtual Agent web or mobile wrapper integrations.

Fatima chooses among the four commands by the Zoom product that each request concerns.